The scheme that Claude Desktop uses to authenticate to an inference gateway is a managed setting, introduced on 2026-04-16 in v1.3036.0 with the choices `auto`, `x-api-key`, `bearer` or `sso`. JSON configuration, from a local file or bootstrap remote, stores the choice at `inference.credential.authScheme`. The equivalent enum key for MDM deployment by plist or registry is `inferenceGatewayAuthScheme`.